**Read-only mode and modular tool loading for Automox in Claude**

Running Claude's connection to an Automox environment in read-only mode is possible, and so is loading its tools in a modular way. A user gets either behavior through optional configuration. The product that supports both is the official Automox MCP server, the Model Context Protocol (MCP) server listed in the Claude marketplace as the Automox plugin for managing devices, patches and policies.